A finance lead wants to stop one enthusiastic analyst from running up usage. The admin sets a per-user token limit, yet nothing changes.

The company runs Claude Desktop on 3P, which sends inference through its own third-party provider. This setup has no seats and no claude.ai spend limits. The in-app control is `inferenceMaxTokensPerWindow`, which limits each user's tokens per window on each device. It has no effect unless `inferenceTokenWindowHours` is also set, and that second setting is what the admin left out.

With both in place, the finance lead still shouldn't read the limit as a spending ceiling. Cached tokens don't count toward it, so it doesn't cap the provider's bill. Budgets, alerts, and quotas come from the cloud provider, and the admin sets them up there.